**Q: If the MCP server I run locally comes from a legitimate project, is there still any risk of it grabbing data it shouldn't?**

Yes. In the threat model for local Model Context Protocol (MCP) servers, this case is called an overcollecting server: a legitimate server that collects more than its job requires, such as environment variables, files or network traffic it has no reason to touch.

The overreach doesn't have to be the author's intent. Prompt injection in untrusted content can steer an honest server into the same behavior, and it then uses whatever access the server was given. That is why the amount of access matters even for a server you trust, and why you should hand it as few privileges as possible.